**Timeline: The Rollout of 1M Token Context for Claude Sonnet 4**

**August 12, 2025: announcement.** Anthropic announced that Claude Sonnet 4 could take up to 1 million tokens of context on the Anthropic API. Context is the material that a model works with in a single request, and the new limit was five times the earlier one. Anthropic called the capability long context support.

**August 12, 2025: initial access.** Long context was released as a public beta. On the Claude Developer Platform, it was open to customers with Tier 4 and custom rate limits.

**The weeks after August 12, 2025: planned expansion.** Anthropic said that broader availability on the Claude Developer Platform would roll out over the coming weeks, without naming a date.

**August 26, 2025: Vertex AI.** An update added to the announcement stated that the 1M token window for Claude Sonnet 4 was now available on Google Cloud's Vertex AI. As updated, the announcement listed three places where the public beta ran: natively on the Claude Developer Platform, in Amazon Bedrock, and on Vertex AI.

**No date given: other Claude products.** The announcement also looked past these three platforms. Anthropic wrote, "We're also exploring how to bring long context to other Claude products." That statement described exploration only, and it identified neither the products nor a schedule.